An ID like `MER-2524` is right or wrong, and a status limited to `on_track`, `at_risk` or `delayed` has three possible values, so exact matching in code can grade both. A sentence such as "Utility relocation by the gas company is running four weeks behind their committed schedule." could be phrased many other ways and needs a second model, the LLM judge. That is how Claude Academy's fictional Meridian eval splits its fields: `project_id` and `schedule_status` to code, `top_risk` to the judge. The principle behind it is that code takes whatever it can check exactly and the judge receives the remainder.